An agency engineer has finished the iPhone version of an app with embedded video meetings. Now her manager wants the same feature for Android phones, and she also needs to understand sign-in and signing concepts that apply to both. The "Next" list on the iOS pointers page of the meeting-sdk skill, in the partner-built Zoom plugin from Anthropic's knowledge-work-plugins repository, points her to three reference files:

- `android.md` for the Android equivalents of the iOS Zoom Meeting SDK pointers
- `authorization.md` and `signature-playbook.md` for auth and signature concepts shared across platforms

The split tells her where to look: platform-specific pointers for the new build are in `android.md`, while the authorization and signature material in the other two files is shared across platforms and serves both her iOS and Android work.